**Deleting a thread from its menu in the project**

A Cowork project has threads if the organization deploys Claude Desktop with its own model provider and has turned on the project coordinator. Deleting a thread from its menu in the project keeps the files that Claude made in it. They stay with the project, in a folder named after the thread. A file already there with the same content isn't added twice, and any other file with a taken name gets a number, such as `costs 2.xlsx`. If the project can't keep the files, for example because one can't be read, the app asks again before deleting them with the thread.